# Cloud provider or Anthropic: who handles which question

An admin with a question about the desktop app or about rolling it out should turn to Anthropic, while a question about the inference service belongs with the cloud provider. This division holds once an organization has left Claude Enterprise for the setup where prompts and responses pass through a third-party provider that the organization configures, known as Claude Desktop on 3P.